# Memory as a directory: how a Managed Agents agent reaches its stores

In Claude Managed Agents, a memory store (beta) is a collection of text documents that persists across sessions. On a cloud environment, an attached store appears inside the session's sandbox as a mounted directory. Two cases differ. On Amazon Bedrock the agent uses memory tools that the service runs, and on self-hosted sandboxes the directory is a synced local copy.

**Location.** Every mount sits under `/mnt/memory/`. Its directory name is a filesystem-safe slug of the store's display name: letters are lowercased, and each run of non-alphanumeric characters becomes one hyphen. "Demo Memory" therefore mounts at `/mnt/memory/demo-memory/`. Application code should not reproduce this rule. The session's memory-store resource reports the exact location in `mount_path` (`mountPath` in Java and PHP, `MountPath` in C# and Go).

**Discovery.** The agent learns about its stores from the system prompt. The platform automatically adds a short description of each mount, giving the display name, mount path, access mode, the store's `description`, and any `instructions` supplied when the store was attached.

**Reading and writing.** The agent works on the directory with the standard agent toolset, the same file tools it uses elsewhere, so that toolset has to be enabled. Anything written beneath the mount path is saved to the store and kept in sync across the sessions sharing it. The parent directory is mounted read-only, which means a write to a different path under `/mnt/memory/` fails.

**Observation.** Memory activity shows up in the session's event stream as regular `agent.tool_use` and `agent.tool_result` events, belonging to whichever tool touched the mount.